**Which equity-research command in anthropics/financial-services creates a sector overview**

An analyst who wants a sector overview report from Anthropic's financial-services plugins is looking for the command described as "Create a sector overview report". It takes the name of a sector or industry as its argument, as its argument hint indicates:

```
argument-hint: "[sector or industry]"
```

That command is the sector slash command, kept in `commands/sector.md` inside the equity-research vertical plugin of the GitHub repository anthropics/financial-services. Equity research is one of the financial-services workflows the repository covers, alongside investment banking, private equity and wealth management.